**Getting a backgrounded workflow run going again**

Suppose you sent a Claude Code session to the background in the middle of a dynamic workflow, a run in which a script coordinates many subagents, and later find it hasn't advanced. The remedy is to request a relaunch from Claude inside that background session. An approval may be needed before the relaunch proceeds; your permission mode determines this. To respond to the approval prompt, attach to the session, which agent view shows under `Needs input`. The same steps apply if you left through the `Move to background and exit` option.